When an OAuth caller of the Claude Admin API cannot update a Workload Identity Federation (WIF) issuer, check the rules that the issuer backs. One rule with an `oauth_scope` outside `workspace:developer` and `workspace:inference`, such as `org:admin` or `workspace:manage_tunnels`, is enough to block the update. To keep the issuers of workspace-scoped rules editable by API, a dedicated federation issuer can be registered for the bootstrap rule, which lets an automated workload manage the federation configuration.